**Q: Remote machine for a Claude Desktop SSH session: Linux only, right?**

It isn't limited to Linux. For an SSH session, where Claude Desktop runs Claude Code on another machine, that remote machine can run Linux, macOS, or Windows, on either x86_64 or arm64, as long as it meets the system requirements. Some things work differently when the remote machine runs Windows, so check those differences before you pick a Windows host.

The basic prerequisite is access: you must be able to log in to the machine with `ssh` from a terminal on your own computer. Try that login first, since you need it to start an SSH session from Claude Desktop.